A product lead at a fitness app comes back from a week away to find that the team's `/claude-api hillclimb` run on their Claude coaching assistant has finished. That command iteratively changes an app and rescores it on a fixed eval. She has ten minutes and no wish to scroll through chat history to learn what happened.

The file to open is `narrative.md`, which is rewritten one last time when the loop ends. The final status table stays on top. Below it comes an executive summary in four parts:

- **Recommended change**
- **Versus baseline**
- **Why trust this**
- **What else was tried**

She reads the table for the final state of the run, then the four parts in order. If a particular coaching case needs a closer look, she moves to `report.html`, which is regenerated after the narrative and holds the per-case detail.